The private registry procedure for the Claude Enterprise MCP tunnel stack lets you run the stack from a registry of your own. It has three ordered steps:

1. Verify the release at the public addresses.
2. Copy the release by digest, using a tool that keeps the digest, such as `crane copy`.
3. Point your Docker Compose or Helm deployment at the copies.

Copy the new images again ahead of each upgrade.